Earlier versions of Claude's computer use tool, `computer_20251124` and `computer_20250124`, are rejected by some models. Claude Opus 5.5 on the Claude API is one of them: it accepts only the `computer_toolset_20260801` toolset and returns a 400 error for anything earlier. The accepted declaration in `tools` looks like this:

```json
{"type": "computer_toolset_20260801"}
```

An integration built on either earlier version can be migrated to the toolset.